**Stopping Claude from reading across sessions for all users**

*Admin here. Claude Desktop on 3P. How do I block Claude from reading users' other chats and tasks, fleet-wide?*

In Claude Desktop on third-party (3P), Claude reaches other sessions through a search and a list of tasks. To turn off both for everyone, add these tool names to `disabledBuiltinTools` in the configuration source that applies on the device:

```json
[
  "mcp__session_info__list_sessions",
  "mcp__session_info__read_transcript"
]
```

Either name alone turns off the search. Note one side effect: `mcp__session_info__read_transcript` also removes project chats, the per-project chat in which Claude starts a thread for each piece of work. If your users rely on project chats, list `mcp__session_info__conversation_search` instead, which turns off both the search and the list in Claude Desktop 20.3155.0 or later and only the search before that version.